A product manager at a property management firm wants tenants to join meetings from inside the firm's app. Before approving the work, he asks how much heavier the app will get on iPhones and on Android phones.

The SDK Size Optimization guide in the Zoom plugin (in Anthropic's `knowledge-work-plugins` GitHub repository) gives approximate sizes for the Zoom Meeting SDK, the software development kit for embedding Zoom meetings. The size depends on which CPU architectures the build includes:

- iOS, universal build with all architectures: ~107 MB
- Android, `arm64-v8a` + `armeabi-v7a`: ~97-108 MB
- Android, `arm64-v8a` only: ~71 MB
- Android, `armeabi-v7a` only: ~47 MB

The name `arm64-v8a` refers to the architecture that most modern Android devices use, and `armeabi-v7a` serves older 32-bit devices. His Android estimate therefore depends on whether the team ships one architecture or both.